**Why gateway models don't appear by default**

An LLM gateway that runs on one shared API key could reveal all of that key's models to everyone who connects. To avoid that, Claude Code leaves model discovery, its startup query of the gateway's `/v1/models` endpoint for the `/model` picker, switched off until someone opts in. For an Anthropic Messages gateway reached through `ANTHROPIC_BASE_URL`, the opt-in can come from managed settings or from an individual developer's environment, and it is `CLAUDE_CODE_ENABLE_GATEWAY_MODEL_DISCOVERY=1`.